**Q: I thought eval grading was pass/fail. My teammate says one of our Claude responses "got a 4." Out of what, and is that bad?**

Most likely out of 10. In a prompt evaluation workflow for Claude, the grader is the step that judges each response by looking at the question and Claude's answer, and it typically scores on a scale from 1 to 10. A 10 represents a perfect answer, and lower scores indicate room for improvement. Claude Academy's example shows how to read the range: a math answer scored 10 is perfect, an answer about the distance to the Moon scored 9 is very good, and an oatmeal answer scored 4 needs improvement. On that scale, your teammate's 4 marks a response with considerable room to get better.